Which does more for a golfer: tips and videos found online, or a lesson in person with a well-chosen coach? One Claude marketplace listing takes a side, granting that online material has some value while ranking a lesson with the right coach as the most effective route to lasting improvement and to playing better with confidence. That view comes from the description of PGA – Play Golf, an app for finding a golf coach.